Asking Claude Code for more effort than your organization permits lowers the level to the permitted maximum, whether you named it with `/effort` or `--effort`. You may see nothing on screen, because in interactive sessions, background agents, and runs with `json` or `stream-json` output the warning is recorded in the debug log. A plain-text `--print` run launched with `--effort` above the maximum reports on stderr instead, stating the level requested and the level applied. Higher levels are also missing from the `/effort` picker. The cause of all this is an organization effort limit, set by admins on Claude Enterprise plans.